# Decision guide: which Anthropic code review example to open

Anthropic's cookbook and quickstart material includes four related examples of agent-driven code review. They differ in platform, completeness and scope.

**You want to learn the find, prove and patch steps on the Claude Agent SDK.** Open "Unblocking code review with the Claude Agent SDK", a standalone recipe in anthropics/claude-cookbooks. The notebook is `claude_agent_sdk/pr_review_crew/pr_review_crew.ipynb`. It assigns a team of agents to a pull request and follows one pull request across the three steps.

**You want those steps on Managed Agents.** Read "Unblocking Code Review with Claude Managed Agents". It builds the same three steps on Managed Agents.

**You want the full app.** Go to `pr-review-crew` in the anthropics/claude-quickstarts repository, at `https://github.com/anthropics/claude-quickstarts/tree/main/pr-review-crew`. It has triage, a skeptic, review, repair and a GitHub Actions workflow.

**You want a recurring review of an entire repository, with no code changes.** Choose "Build a Scheduled Repository Reviewer", whose notebook is `scheduled_repository_reviewer/scheduled_repository_reviewer.ipynb` in the same `claude_agent_sdk` directory. The cookbook presents it as the counterpart of the pull request recipe. In it, one read-only agent reviews a whole repository on a schedule, whereas the pull request team reviews each pull request and writes fixes.

Two questions settle most cases. The first is whether the thing under review is a pull request or a whole repository. The second, for pull requests, is whether you need the Agent SDK notebook, the Managed Agents version or the full app.